**My Messages API request fails with "Tool names must be unique." I have my own `wait` tool and just added async tools. What's wrong?**

Your custom tool collides with the wait tool, which async tools use and whose name is always `wait`. The Claude Messages API returns this 400 `invalid_request_error` whenever two entries in `tools` share a name. Since the wait tool's name is fixed, your custom tool is the one that has to change. Pick a distinct name for it, for example `pause_job`. Then go through `messages` and rename every earlier call to that tool so the history matches the new definition. The same rule applies to any other pair of duplicates: each custom tool needs a name of its own.